**I'm new to the claude-for-legal litigation plugin and just got our first incoming letter. What files should I expect to end up with for it?**

Each inbound item in the litigation-legal plugin (in Anthropic's anthropics/claude-for-legal repository) gets its own folder, `inbound/[slug]/`, where the slug is a short name identifying the item. It looks like this:

```
inbound/
├── _README.md
└── [slug]/
    ├── incoming.pdf
    ├── triage.md
    └── response-v1.docx
```

`incoming.pdf` is the original; it can instead be an .eml or .docx file, or a link or pointer to the original. `triage.md` is the analysis, covering scope, merit, options and a recommendation. `response-v1.docx` is the drafted response and exists only if the company responds, with v2 and v3 added as the draft is iterated.